**Q: How far does `user.interrupt` reach once workflow runs are involved in a Claude Managed Agents session? I've used it on plain multiagent sessions for a while.**

Less far than you're used to. In a session with dynamic workflows (Managed Agents is in beta), keep three rules in mind:

- No workflow run ends because of an interrupt.
- Putting the ID of a run's thread in `session_thread_id` stops nothing. You can recognize those threads by their non-null `workflow_run_id`.
- Pending tool calls on other child threads, meaning those outside a run, do get closed by an interrupt. Your client shouldn't depend on that happening for a run's thread.

The last rule matters for code that treats an interrupt as clearing all outstanding tool calls. That assumption isn't safe for threads that a workflow run created.